**Salim Jernite on Fountain's goal**

Salim Jernite, Chief Product Officer at the frontline workforce management platform Fountain, said the company "set out to reduce the manual effort required to screen, onboard, and support high volumes of frontline workers." In Anthropic's case study on Fountain, he explained that the aim was to automate tedious tasks too nuanced for rules-based systems. His examples were evaluating candidate fit, interpreting worker feedback and resolving support issues, all while ensuring compliance and accuracy.